"It got two of the three regions, so why is the score zero?" asks Hannah, a product manager reading test results for her team's documentation bot.

Her team modeled its tests on the end-to-end evaluation in the Claude Cookbook's Retrieval Augmented Generation guide (July 2, 2024), where a judge model compares each Generated Answer with a reference Correct Answer and returns `true` or `false`. In the recorded run, the judge was Claude 3.5 Sonnet, and it marked partly right answers incorrect when one critical piece was missing. An answer that named Canada and Europe but left out the United States failed. So did an answer that omitted a release date, May 10th, 2024.

Contradiction also failed. An answer that recommended Claude 3 Haiku where the reference named Claude 3 Sonnet was marked `false` despite its detailed reasoning. Hannah should read the `<explanation>` text to see which piece was missing or contradicted.